Deleting a Claude Tag Bundle credential through the Claude Tag API (beta, Claude Enterprise only) removes the access that the credential gave Claude to an outside service. That access ends within about a minute. The deletion doesn't touch the service itself, where the secret remains valid. If the secret leaked, revoke it at the service as well.